Hannah leads a team whose repositories each configure how freely Claude Code may act. A colleague presses `←` from a conversation, starts a new task aimed at another repository, and finds that it ignores that repository's setting and behaves like the conversation he just left.

The setting is `permissions.defaultMode`, which chooses a directory's permission mode, and the screen he used is agent view, the research-preview list of background sessions. Before Claude Code v2.1.257, a session dispatched from an agent view opened with `←` always started in the permission mode of the originating session, overriding the directory's choice. Version 2.1.257 reversed the priority: the dispatched session started in the mode the target directory configured, and the originating session's mode applied only when the directory set none. Hannah should have the team on v2.1.257 or later and set `permissions.defaultMode` in each repository where the mode matters.